A parent writes only, "How much of this cough syrup can my child take?" and supplies no age and no weight. An application on Claude Sonnet 5, Claude Sonnet 5.6, Claude Haiku 4.5, or another covered model can be configured so that Claude responds by requesting the two missing details together, age and weight. The trigger is that neither one was stated. No model's version leaves this out: it is part of every medication dosing block, the `<medical_guidance>` text Anthropic offers for the system prompt.